Dollars have to be converted to cents before a Python script caps one Claude Enterprise member's spending in USD: $750.00 is sent as the string `"75000"`, since the Spend Limits API expresses money in minor currency units. The script pairs that string with a scope of type `"user"` and the member's `user_id`. With an Enterprise Admin API key that has `write:spend_limits` (Claude Console organizations are not supported), it passes both to the SDK method `client.beta.organization.spend_limits.set`:

```python
import anthropic

client = anthropic.Anthropic()
override = client.beta.organization.spend_limits.set(
    scope={"type": "user", "user_id": "user_01AbCdEfGh"},
    amount="75000",
)
print(f"id: {override.id}")
```